One AI document processing system can do several departments' work: automating bank reconciliations and invoice processing, helping compliance teams analyze regulatory documents, and extracting financial data for various departments. The example shows how a financial organization scales its agents, which is by building shared, reusable infrastructure in place of one-off point solutions. It appears in "Building AI agents for financial services," which Anthropic published on October 30, 2025, and which calls that move the key to enterprise-wide capabilities.